`blockedMarketplaces` lists marketplace sources to block in Claude Code managed settings, the policy an organization deploys to developer machines. On v2.1.277 or later, an invalid individual entry is stripped and the valid subset is enforced. An entry that parses but can never match, such as a `hostPattern` regex that doesn't compile, is kept with a warning; it blocks nothing until fixed, but marketplace restrictions stay active. A wholly invalid value is dropped with a warning. Earlier versions drop the whole key when its value or any entry is invalid.